**Q: New to this. Where does the self-hosted Agent Proxy for Claude Code actually get the credentials it attaches, and does Anthropic end up storing them?**

The self-hosted Agent Proxy (public beta) has three sources:

* **Its secrets file**, a YAML file on the proxy's machine. A credential in claude.ai names an entry in that file with a secret reference.
* **Its own cloud identity**, on AWS or Google Cloud.
* **Your organization's settings**, meaning credentials saved in a bundle in **Organization settings > Claude Tag**. A bundle is a named set of access, such as connectors and allowed domains.

On storage: Anthropic stores a secret when you save the secret itself in your organization's settings, or when you sign in to a service with OAuth there.